**Some transcripts from our Claude Code self-hosted runner have no file diff after a Bash command. I assume that's deliberate and there's a setting for it?**

Correct on both counts. Since Claude Code 2.1.330, Bash commands on the self-hosted runner skip the file diff when nothing needs it, which means a transcript can lack the diff. To get every diff, set `bashEditDiffEnabled` to true in managed settings:

```json
{
  "bashEditDiffEnabled": true
}
```

Managed settings are the location named for this option. Without it, expect the runner on 2.1.330 to produce a diff for a Bash command only when something needs that diff.